A library-cataloging assistant routes customers to one of two workspaces, and its error router assumes that approval refusals come from only one of them. Then a small-town library's request in the other workspace is refused, and the router files it under the wrong playbook.

The vendor offers Enterprise Frontier Safeguards (EFS), so one workspace has EFS on and the other doesn't. The refusal code was `access_transparency_not_approved`, and that code isn't limited to the workspace with EFS on. The workspace without EFS can return it too.

The router needs to look at which workspace served the request as well as the code. From the workspace with EFS on, the usual approval checks apply, such as confirming an approved user profile ID. From the workspace without EFS, the refused request is handled under the rules for customers without EFS.